**Software that attends a Zoom meeting to record or transcribe it**

Recording a Zoom meeting, transcribing it, running real-time AI such as sentiment or summarization, or carrying out automated interactions can all be handled by a program that enters the meeting as one of its participants. Such a program runs headless, meaning without a user interface. The partner-built Zoom plugin for Claude, kept in the anthropics/knowledge-work-plugins repository, calls these programs meeting bots and covers them in a use-case guide of that name.